**Q: Confused here. Claude Code warned me about a "dangerous rm operation", but the command has no `rm` in it at all. Is that a bug?**

It's expected if the reason reads:

```text
Dangerous rm operation not ruled out — the shell may read this command differently than it was parsed
```

This means the shell may read the command differently than Claude Code did. A removal could therefore sit in a part that went unchecked, even with no `rm` present.

In `auto` or `bypassPermissions` permission mode, the same check can show up as a denial with this sentence:

```text
This command could not be checked for dangerous rm operations: the shell may read it differently than it was parsed.
```